# Decision guide: is the workspace missing, or is Windows blocking it?

Two different messages in Claude Desktop on third-party (3P) concern Claude's workspace, and they call for different responses.

**If the message is "Couldn't download Claude's workspace"**, the VM workspace bundle didn't download properly. After a simple interruption, another attempt solves it: click **Retry** on the message, or start or open a task. Restarting the app also makes an attempt if the Claude tab is on, but not when `disableAutoUpdates` is `true`.

**If the banner is "A Windows security policy is blocking Claude's workspace"**, a user-rights policy is preventing Claude's virtual machine from starting. The banner is specific to Windows and appears on standard (non-3P) installs too. Confirming signs:

* Tasks start, yet the shell commands Claude runs inside them fail.
* Advanced file analysis in Chat fails, because it relies on the same virtual machine.
* The text copied by **Copy details** contains `0x80070569`.

The virtual machine's account belongs to the built-in group `NT VIRTUAL MACHINE\Virtual Machines` (SID `S-1-5-83-0`), which must hold **Log on as a service**. Any Group Policy defining that right overwrites the device's account list rather than extending it. Omitting the group, or placing it under **Deny log on as a service**, stops the virtual machine.

To identify the Group Policy Object that sets the right, open an elevated Command Prompt and choose by architecture.

Most devices (open `gpresult.html` from the current folder):

```
gpresult /scope computer /h gpresult.html
```

Arm64 devices (open `gpresult.html` from `%USERPROFILE%`):

```
%windir%\SysWOW64\gpresult.exe /scope computer /h "%USERPROFILE%\gpresult.html"
```

On Arm64 versions of Windows, `/h` works only with the `SysWOW64` copy of `gpresult`.